An office manager at a dental practice uses Claude for hiring, inbox triage and collections, and she wants to know whether the ownership check on connected drives applies only to grant writing. In Anthropic's Small Business plugin it reaches further.

The tenant-scope rules, which hold that a connected document store is not the owner's by default, govern `grant-rfp-writer` first, for past submissions from Drive or M365. The same four rules are linked at the first read in eight other skills:

- `proposal-builder`
- `contract-review`
- `job-post-builder`
- `hiring-screener`
- `inbox-manager`
- `speed-to-lead`
- `outreach-composer`
- `invoice-chase`

In each of them Claude is told to confirm ownership before reading, search by name and never browse, avoid substituting a document store for a missing connector, and discard anything from a mismatched store. Her hiring, inbox and invoice work falls under the same rules.